Given one customer's user profile ID, a few lines of Python show which Enterprise Frontier Safeguards (EFS) buckets that customer has registered with a platform. The script creates an Anthropic client, passes the ID inside a list, and reads `id` from each item that comes back:

```python
client = anthropic.Anthropic()

storages = client.beta.organization.external_storage.list(
    user_profile_ids=["uprof_011CZkZCu8hGbp5mYRQgUmz9"],
)

for storage in storages:
    print(storage.id)
```

The call lives in the SDK's beta namespace and is named `client.beta.organization.external_storage.list`, after External Storage, the Admin API's name for these buckets.